For designing and building user interfaces from Claude Code, the plugin marketplace on claude.com lists an entry that does this work with an installed desktop app. That app is the Kombai desktop app, and the plugin goes by the same name, Kombai. A user starts the interface work from Claude Code, with the desktop app installed. The marketplace marks the Kombai plugin as Anthropic verified.